A developer is about to spend a week writing detailed release-checklist instructions for Claude. Her team uses more than one AI tool, and she worries the work will be usable in only one of them.

Writing the checklist as a skill addresses that. A skill is a directory of instructions, scripts, and resources, with a `SKILL.md` file that defines when it should be activated and what instructions to follow. Skills in Claude follow the Agent Skills specification, an open standard published at agentskills.io/specification. A skill written for Claude therefore also works in other tools that adopt the specification.

The condition is adoption, so she should check whether each of her team's other tools supports Agent Skills. Within the Claude apps, she turns the skill on in claude.ai or the desktop app, and Claude loads it when a request matches its description.